# Troubleshooting: the HIPAA configuration is on in Microsoft Foundry, but some Claude Desktop sessions still can't hold PHI

**Applies to:** Claude Desktop on third-party (3P), the deployment mode that routes inference through a provider you configure, when that provider is Microsoft Foundry.

**Symptom:** An administrator has enabled the HIPAA configuration and expects every part of the app to be usable with protected health information (PHI).

**Cause:** HIPAA eligibility through Microsoft Foundry covers less than the whole app. Anthropic's API accessed through Microsoft Foundry is an Eligible Service while the HIPAA configuration is enabled. This holds for both hosting options, Hosted on Anthropic and Hosted on Azure, and each one requires a business associate agreement (BAA) with Anthropic. Claude Code and Cowork through Microsoft Foundry aren't Eligible Services, and enabling the HIPAA configuration does not change their status.

**The case that is easy to miss:** A message typed on the home screen can look like a simple chat. Unified Claude, which combines chats and longer tasks into one experience, is on by default. For each home-screen message it starts a task, and a task is a Cowork session. Those messages therefore fall under the Cowork restriction.

**Resolution:**

1. Confirm that the HIPAA configuration is enabled and that the BAA with Anthropic is in place, whichever hosting option was selected.
2. Keep PHI out of Code sessions that use Microsoft Foundry.
3. Keep PHI out of Cowork sessions that use Microsoft Foundry.
4. Treat messages sent from the home screen as Cowork sessions, and keep PHI out of them too.

Anthropic's Trust Center has more detail on implementation.